**Eighteen tools for a Statsig project in Claude**

Eighteen tools make up the full list, and half of them fall outside the gate, experiment, and dynamic config groups. Three of those share the `api_` prefix: `api_read`, `api_write` and `api_destructive`. Two more end in `_read`, namely `log_read` and `metric_read`. The last four are `discover_tools`, `fetch`, `get_context` and `search`. This tool list belongs to the Statsig connector, a Claude marketplace plugin whose available tools vary with user access and project configuration.